Marcus was writing an onboarding sheet for new hires and wanted to separate the commands that came with Claude Code from the ones his team had set up itself. Two commands that colleagues kept typing appeared nowhere in the team's own files, and one developer on an older February 2026 install could not find them at all.

The two were `/simplify` and `/batch`. Both are bundled slash commands: they ship with Claude Code and are typed at the prompt with a leading slash. They were added in Claude Code 2.1.63, released February 28, 2026, which explains why an install from before that release lacked them. Marcus listed both as bundled and added a line telling new hires to check their version first:

```bash
claude --version
```

The sheet gave 2.1.63 as the version in which `/simplify` and `/batch` arrived.